# Why the Model Context Protocol Has Extensions

A protocol used by many independent clients and servers has to balance two needs. Implementers want a stable core, and the community wants room to try new capabilities. The Model Context Protocol (MCP) addressed this in SEP-2133, "Extensions", a Standards Track proposal written by Peter Alexander, created on 2025-01-21 and submitted as PR #2133.

The proposal began from a gap. At the time, MCP offered no guidance on how an extension should be proposed or adopted. Without a process, it was unclear how extensions were governed, what was expected of implementations, and how the specification should refer to extensions.

SEP-2133 answered with a lightweight framework built on optional, composable extensions, along with a governance model and a structure for presenting them. The ecosystem can evolve and experiment while the core protocol stays stable, and a new capability does not have to be adopted by every implementation.

In the proposal's definition, an extension is an optional addition to the MCP specification that defines capabilities beyond the core protocol. The functionality can be of three kinds:

- **Modular:** a distinct feature, such as authentication.
- **Specialized:** logic specific to an industry, for example.
- **Experimental:** a feature being incubated for possible inclusion in the core.

SEP-2133 reached Final status and is preserved as a historical record of the design as it was accepted. Protocol changes made after finalization do not appear in it. For authoritative requirements, implementers go to the current MCP specification and its changelog.